**What runs before a tool call in the PayPal plugin for Claude**

One part of the PayPal plugin for Claude is defined by its timing: the plugin's marketplace listing describes it with the words "Runs before a tool call." It ships as part of the plugin, which helps developers integrate payments, subscriptions, invoices, disputes and more through PayPal's APIs and MCP (Model Context Protocol) server. This component is named `PreToolUse`.